Marta administers Claude Desktop on 3P for an engineering consultancy. She wants one tool to be unusable without exception, and her first attempt was a sentence in the safety classifier's rules saying that Claude should never use it.

Those rules live in `autoModeRules`, the key that tunes the classifier of Auto mode, the mode in which the classifier reviews Claude's actions and blocks those it judges risky. They are the wrong instrument for a guaranteed block, for two reasons. A model applies the rules. An `allow` rule can also overrule a `soft_deny` rule, so a block written there may lose to another entry.

To block a tool for certain, Marta should use the `disabledBuiltinTools` key. She can keep `autoModeRules` for describing what her organization trusts and for allow and block rules that the classifier weighs.